Connectors link Claude to your own tools, such as your calendar, email, and files. In a Claude Tag direct message (DM), which runs on your own Claude account, Claude uses those connectors only for what you ask it to do. You control which ones stay linked: any connector can be disconnected from the connector settings of your Claude account.